A refused delete is not always harmless for External Storage managed with the Anthropic Terraform provider. If the storage is `draining`, the refused delete can begin a removal, and that removal cannot be undone. A further Terraform destroy completes it. To tell whether the removal has begun, check this attribute of `anthropic_beta_external_storage`, which is then true:

```
status.draining.removal_started
```